A daily executive briefing at one Fortune 500 company is produced by an agent that draws on email, calendar, CRM and financial reporting systems at the same time. This CEO productivity agent came from Athena Intelligence, a startup building on Claude, along with KPI dashboards for multiple departments and a custom workflow solution. Anthropic's case study puts the deployment at four weeks, versus 12+ months of implementation for the platform it replaced. Legal, HR and finance teams there had earlier invested millions in competing platforms.